**When an absent check is worth raising in a C# SDK review**

Only two situations let a reviewer of the Anthropic SDK for C# raise an absent check: the value decides a security or permission question, or the code reads into an error body that may not be an object and would throw (the fields it reads still pass through as-is). Otherwise, absent response checks, absent type checks on input the caller's types cover and absent client-side validation stay unreported, and idiom or robustness is no ground for proposing them. Nor is what an application can do to its own process, credentials or telemetry a finding. `REVIEW.md` in anthropics/anthropic-sdk-csharp sets these limits.